**Decision guide: which way of using Claude produces Access Transparency events?**

Access Transparency writes an `anthropic_access` event to the Compliance API Activity Feed when an Anthropic employee views covered content. Whether content counts as covered depends on the surface it passed through. The following questions sort that out for an organization that has the feature enabled.

**Do you call the Claude API at `api.anthropic.com`?** Prompts, completions and data embedded directly in the API inputs are covered. Two APIs on that host are exceptions: the Message Batches API and the Files API fall outside Access Transparency, just as they fall outside zero data retention (ZDR).

**Do your developers use Claude Code with an API key?** That traffic is covered, because it is treated as Claude API traffic.

**Are you trying prompts in the Playground in the Claude Console?** The Playground is not covered.

**Do you work on AWS?** The product matters. Claude Platform on AWS is covered, and its events appear in the Compliance API and not in AWS CloudTrail. Amazon Bedrock is operated by a partner and is not covered, so refer to Bedrock's own transparency controls.

**Do you work on Google Cloud?** Check who manages the offering. Claude Models on Google Cloud (Anthropic managed) is covered, with events in the Compliance API that you read using Google Cloud credentials. The Google managed version is partner-operated and not covered, and its own controls are the place to look.

**Are you on Microsoft Foundry?** Access Transparency is not available there.

**Do people use Claude through a seat or subscription?** Claude for Enterprise (claude.ai seats) and Claude for Work are not covered. Claude Free, Pro, Max and Ultra are consumer plans and are not eligible.